A modern connection in the Model Context Protocol, meaning one that uses the 2026-07-28 revision, is sessionless and per-request. No session id exists, so the client SDK sends the server no HTTP `DELETE`. Disconnecting in the MCP Inspector is therefore purely local. This contrasts with legacy Streamable HTTP, where the server may assign an `Mcp-Session-Id` and the client tears it down with a `DELETE`.